**Members of the `DocumentBlockParamSource` union**

In the Claude API C# SDK, `DocumentBlockParamSource` is the type of `DocumentBlockParam.Source`, the property that supplies a document block with its PDF or other document. Being a union, it holds exactly one of these classes at a time:

1. `Base64PdfSource`
2. `UrlPdfSource`
3. `PlainTextSource`
4. `ContentBlockSource`
5. `FileDocumentSource`

An instance of a member class is assigned straight to `Source`, as with the first one here, where `base64String` holds the encoded PDF:

```csharp
new DocumentBlockParam { Source = new Base64PdfSource { Data = base64String } }
```